Manual redemption of fallback credit, the Claude Messages API beta (`fallback-credit-2026-07-01`) that cheapens a retry on another model, is meant for particular applications. It fits code that runs its own retry after a refusal, workloads that cache long system prompts or conversations, and cases where the second model should carry an answer forward instead of restarting. An application with no custom logic to add should pick server-side fallback or client-side fallback, each of which applies the credit on its own.